**Which libraries go in the build file**

Two teammates at a logistics firm each generated an empty Spring Boot project. Lena builds with Maven, Raj with Gradle, and neither knows what to add so an AI client can call their weather code.

The Spring AI Java weather server for the Model Context Protocol (MCP) needs two dependencies: `org.springframework.ai:spring-ai-starter-mcp-server` and `org.springframework:spring-web`. Lena declares them by groupId and artifactId:

```xml
<dependencies>
      <dependency>
          <groupId>org.springframework.ai</groupId>
          <artifactId>spring-ai-starter-mcp-server</artifactId>
      </dependency>

      <dependency>
          <groupId>org.springframework</groupId>
          <artifactId>spring-web</artifactId>
      </dependency>
</dependencies>
```

Raj writes the same pair in Gradle:

```groovy
dependencies {
  implementation "org.springframework.ai:spring-ai-starter-mcp-server"
  implementation "org.springframework:spring-web"
}
```

The group names differ: the MCP starter sits under `org.springframework.ai`, and the web library under `org.springframework`. Both projects require Java 17 or higher and Spring Boot 4.1.x or higher.